A refresh of a linked cloud account in Claude Platform's Verification Portal can come back with “Couldn’t verify access”. Three explanations are possible: someone removed the access, it was configured in a form the portal no longer accepts, or it was never configured. Whichever applies, you grant the access again. The AWS account, Google Cloud project or Azure subscription remains linked while you do so.